"Where do I switch the reasoning off?" asks an engineer at a museum who is defining an exhibit-label drafting agent on Claude Managed Agents. His earlier prototype called the Messages API with Claude Haiku 5.5 and sent `"thinking": {"type": "disabled"}`, which works on that model at `low`, `medium`, and `high` effort and returns a 400 error at `xhigh` or `max`. He can't find a matching setting on the agent.

None exists. An agent in Claude Managed Agents has no `thinking` field, because the platform chooses the thinking configuration. It runs adaptive thinking, where Claude determines whether and how much to think. Claude 4.5 models are the exception and get extended thinking with a fixed, unchangeable token budget.

He should leave `thinking` out of the agent definition. Any step that needs direct control of that field is a `messages/create` request on the Messages API.